An operations team sizing a Claude Opus 5.6 deployment should first check what its current arrangement depends on. If the workload runs on Claude Opus 4.1, 4.5, 4.6, 4.7 or 4.8 and the organization has a commitment, the capacity plan for `claude-opus-5-6` has to work without that commitment's service, which is Priority Tier.